At an architecture firm, an IT developer builds a tool that decides where Claude is active in Slack. Project leads keep switching Claude off in their channels or altering how guests are handled, and his records drift out of date.

Claude Tag read-only mode stops both edits. While it is on, claude.ai and Slack refuse manual changes to `enabled`, the setting for whether Claude is on, and to `guest_policy`, the guest policy. Neither refusal has an exception, and organization owners are refused too.

The setting rules reach four places: channels, group direct messages, workspaces, and the Slack defaults, meaning Claude Tag's **Slack** page in claude.ai. A lead therefore cannot flip `enabled` at the workspace level instead. The mode belongs with the Claude Tag API, a beta available to Claude Enterprise organizations only.